`ant apply --yes agents environments` is the one-time provisioning command of the assistant-ui × Claude Managed Agents quickstart in anthropics/claude-quickstarts. It provisions the agent and the environment into `claude-lock.json`.

```
ant apply --yes agents environments
```

The command needs ant 2.0 or later. For credentials it needs either `ant auth login` or an exported `ANTHROPIC_API_KEY`, and it does not read `.env`. The project's CLAUDE.md includes `--yes` because Claude, when it runs the command, has no terminal for the prompt.